Creating connections, standup showcases and sharing skills are three mechanisms that startups used so that prototype contributions from across the company were systemic and not left to chance or individual ambition. At the interviewed companies, anyone could take an idea from 0 to 1, meaning to a working prototype, while marketers kept their focus on marketing and developers on developing. These findings come from the "Everyone ships" principle of "The Claude Code guide for startups," dated August 20, 2026, which credited such mechanisms to the most effective startups.